Parent organization owner and parent organization admin are the two roles that Claude centralized management (beta on Enterprise plans) adds to run the console at admin.claude.com. An owner can do everything at the parent level, including choosing who holds the owner and admin roles, and every parent organization needs at least one owner. An admin can do everything at the parent level except choose owners and admins. Both roles are assigned on the Admin roles page and are separate from child organization permissions.